**Does a session-scoped credential let me post messages to that session?**

*I assumed a credential limited to one session could do anything within that session. But sending a message to my async tools session with it gets refused.*

That assumption doesn't hold for messages. In Claude Managed Agents (beta, header `managed-agents-2026-04-01`), a session with async tools rejects a `user.message` event when the request uses a credential limited to one session. The same applies to a credential that Anthropic issued to the agent's environment. The status is either 403 or 400, so error handling that watches for only one of them can miss this cause. Move the send into your application, which is where messages to the session should come from.